A farm-equipment maker has cloud credits with three different providers, and its engineers want to run a tractor fault-diagnosis assistant on whichever account has credit left. The assistant depends on Claude reasoning through error codes before it answers, so the team lead asked whether that ability is production-ready everywhere or still in beta somewhere.

Thinking, the Claude feature in question, has stable status on each of these platforms:

- Claude API
- Amazon Bedrock
- Amazon Bedrock (bedrock-runtime)
- Claude Platform on AWS
- Claude Models on Google Cloud (Anthropic managed)
- Claude Models on Google Cloud (Google managed)
- Microsoft Foundry

That covers the team's AWS, Google Cloud and Microsoft options, and none of them lists thinking as beta. Thinking is also eligible for zero data retention (ZDR), with one exception to note: restrictions apply to Covered Models.